When a colleague hands over early work, the usual response is feedback that leads to a better version. The same habit applies to an AI like Claude: its first response is assumed to be a draft and is improved through iteration. Claude Academy teaches this in a 5-minute lesson, number 15 in the beta course AI Fluency for Scientists, titled "Treat the first output as a draft".